**Q: Suppose I mistype the value of `allowManagedPermissionRulesOnly` in managed settings. Does Claude Code ignore it and leave the lock off?**

On Claude Code v2.1.282 or later, it fails closed. Top-level managed keys that have a single restrictive value, including `allowManagedPermissionRulesOnly`, `disableAutoMode` and `skipDangerousModePermissionPrompt`, read as that restrictive value whenever Claude Code can't read what you set, until you fix it. The report says the key `was present but invalid` and names the value in use.

Some inputs are exceptions. `null` removes the key. A quoted `"true"` or `"false"` on a Boolean key reads as that Boolean, and `/status` shows a notice asking you to remove the quotes. `disableAllHooks` differs: in settings you deploy, an invalid value, even a quoted Boolean, is dropped with a warning.